**Session Delete, compared with Archive**

Delete permanently removes four things belonging to a Claude Managed Agents session: the session, its event history, its container (the isolated compute instance where the agent's tools execute) and its checkpoints. Archive is the other option, turning the session read-only. Neither operation can be taken back, since deletion is permanent and archiving is not reversible. The `ant` CLI exposes both:

```sh
ant beta:sessions archive  --session-id "$SID"
ant beta:sessions delete   --session-id "$SID"
```